An Anthropic SDK calling the Claude API with an Idira Secure Workload Access (SWA) identity needs a current JWT-SVID, the short-lived JSON Web Token with the workload's SPIFFE ID. There are two ways to supply it. Your code can fetch it from the SWA Agent through a token provider. Alternatively, the SDK reads a file whose token is swapped out ahead of expiry, and the program that keeps that file current is spiffe-helper.